A token provider setup for Idira Secure Workload Access (SWA) takes the place of the final four steps of the file-based Workload Identity Federation procedure: running spiffe-helper, setting the file-based environment variables, calling the Claude API, and checking the result. The provider is a function that fetches the JWT-SVID identity token from the SWA Agent for the Anthropic SDK. Earlier work, such as registering the issuer and creating the federation rule, is still required. The rule has to match the SPIFFE ID of the workload itself, and that ID can differ from the one spiffe-helper gets.